Claude Mythos Preview is, according to Anthropic's cybersecurity solutions page, the first model to consistently break through the sandbox protections that modern browsers and operating systems rely on. Other frontier models, the page said, still stopped at that wall. Anthropic contrasted this with the situation a year earlier, when the most capable AI models could spot security flaws but could not reliably exploit them. Its conclusion was that "Defenses built on last year's assumptions are already behind."